**Picking scan results out of OpenTelemetry logs from Claude Desktop on 3P**

To separate security scan results from other log records in your OpenTelemetry collector, look at the record's body. Claude Desktop on third-party (3P) reports the results of skill scanning, its check of user-added skills and plugins for malicious content, as log records after you set `otlpEndpoint`. A result for a skill has the body `custom3p_skill_scan_completed`. Plugin results use a different body starting with Claude Desktop 20.10192.0: `custom3p_plugin_scan_completed`.